Memory leaks, database connection issues, and service scaling are routine incidents that an agent can handle, passing a problem to people only when it calls for human judgment, according to Anthropic. Such an agent watches system health, reads through complex log files, links errors across microservices, and applies targeted fixes. In "Scaling agentic coding across your organization," a guide reflecting insights as of August 2025, Anthropic calls this intelligent on-call automation.